"Where did this multiplier come from?" The product lead at a meal-kit company is reading a report on the Claude API costs of its substitution assistant, and nothing in it shows whether the numbers were looked up or recalled.

A Claude API cost report should make its lookups visible in three ways. It lists which Anthropic pages were fetched and when: Pricing for per-model rates and multipliers, Cost Optimization for measured expectations, and Preserved thinking if a history, `system`, `tools` or model change is proposed. It names the fetched page beside every figure taken from it. It also says plainly when a fetch failed.

The developer adds a short header:

```
Pricing: fetched Monday 10:15 UTC
Cost Optimization: fetch failed; lever effects shown as relative buckets
```

The lead can now see that the lookup happened and trace each rate to its page.